# Glossary: pagination vocabulary in the Anthropic Python SDK

**Pagination.** The Claude API's list methods split their results into pages. The entries below use `client.messages.batches.list(limit=20)`, which lists Message Batches, in async code. In non-async code, remove each `await` and write `for` where `async for` appears.

**Auto-pagination.** Looping directly over a list call visits the items of every page, and the SDK requests further pages when the loop needs them:

```python
all_batches = []
async for batch in client.messages.batches.list(limit=20):
    all_batches.append(batch)
```

**Page object.** Awaiting the list call, with no loop over it, gives you the first page:

```python
first_page = await client.messages.batches.list(limit=20)
```

**`data`.** This attribute holds the items of that page alone, and an ordinary loop reads them:

```python
for batch in first_page.data:
    print(batch.id)
```

**`last_id`.** The cursor for the next page is available as `first_page.last_id`.

**`.has_next_page()`.** This method tells you whether another page follows the current one.

**`.next_page_info()`.** It returns the details that will be used to fetch the next page.

**`.get_next_page()`.** Calling it fetches the following page. Together with the two methods above, it offers more granular control than the automatic loop:

```python
if first_page.has_next_page():
    print(first_page.next_page_info())
    next_page = await first_page.get_next_page()
    print(len(next_page.data))
```